**Lowercasing everything before a tag query**

*Our tooling normalizes input to lowercase. Is that safe for project tag filters in the Usage and Cost Analytics API?*

It's safe for keys and unsafe for values. In a report request (project tag reporting is in beta, header `analytics-usage-cost-2026-08-24`), keys match without regard to case, so `region` finds a key stored as `Region`. Values are case-sensitive, so `cc-4410` won't match `CC-4410`; send values exactly as they were set.

The response needs attention too. Rows show each key in its stored spelling, whatever spelling you sent. If the key is stored as `Region`, code that looks up `region` in a row is using the wrong name, and it has to read the value with `Region`.